Forty-three characters is both the shortest length the Zoom plugin's PKCE guide expects for one PKCE value and the exact length it expects for the other. The value allowed to run from 43 up to 128 characters is the code_verifier. The value fixed at 43 is the code_challenge, on the condition that it was produced with S256, the SHA256 method. PKCE means Proof Key for Code Exchange, and the partner-built Zoom plugin lives in Anthropic's knowledge-work-plugins GitHub repository.

```javascript
console.log('Verifier length:', code_verifier.length); // Should be 43-128
console.log('Challenge length:', code_challenge.length); // Should be 43 for S256
```